Checking a Workspace's membership from the terminal takes one curl command against `api.anthropic.com`. With the Workspace ID and an API key stored in environment variables, the key travels after the word `Bearer` in an `Authorization` header:

```bash
curl https://api.anthropic.com/v1/organizations/workspaces/$WORKSPACE_ID/members \
    -H 'anthropic-version: 2026-10-21' \
    -H "Authorization: Bearer $ANTHROPIC_API_KEY"
```

This GET request reaches the Claude API's beta organization endpoint named List Workspace Members.